A comic-book shop's newsletter went out with one issue summary that broke off after "and then the villain". The Ruby script behind it sends Claude a Message Batch (many requests submitted as one job) and publishes every entry marked as a success.

In the Claude Ruby SDK, `:succeeded` covers refused and cut-off replies as well as complete ones. The reply sits in `result.message`, and its `stop_reason` has to be checked before the text is trusted. The text comes from joining the blocks of type `:text`.

```ruby
client.messages.batches.results_streaming(batch.id).each do |entry|
  result = entry.result
  next unless result.type == :succeeded
  text = result.message.content.filter_map { |block| block.text if block.type == :text }.join
  puts "[#{entry.custom_id}] #{result.message.stop_reason}: #{text}"
end
```

With the stop reason printed beside each summary, the editor can review the doubtful ones before sending.